**Restrict to roles with Claude Tag access (Enterprise)**

**Restrict to roles with Claude Tag access** is the label of the Claude Tag access toggle on the Enterprise plan. With it on, a person can use Claude in Slack only if two conditions are met: they have a connected Claude account in the organization, and their role grants the **Claude Tag in Slack** capability. The toggle is off by default, and in that state anyone in the connected Slack workspace can use Claude.